**Could someone show a working built-in tool config for a GitHub agent on Claude Managed Agents? I keep guessing at the nesting.**

Here is one in the Python SDK, for an agent named `GitHub Agent` on model `claude-opus-5-6`:

```python
agent = client.beta.agents.create(
    name="GitHub Agent",
    model="claude-opus-5-6",
    mcp_servers=[{
        "type": "url",
        "name": "github",
        "url": "https://api.githubcopilot.com/mcp/",
    }],
    tools=[
        {
            "type": "agent_toolset_20260401",
            "default_config": {"enabled": True, "permission_policy": {"type": "auto"}},
            "configs": [
                {"name": "web_fetch", "enabled": False},
                {"name": "web_search", "enabled": False},
            ],
        },
        {"type": "mcp_toolset", "mcp_server_name": "github"},
    ],
)
```

`agent_toolset_20260401` is the agent toolset. Its `default_config` sets `enabled` to true with a `permission_policy` of type `auto`. The `configs` list holds per-tool entries, and here two of them switch off `web_fetch` and `web_search`. The separate `mcp_toolset` entry refers to the GitHub MCP server by name.